**Taking a compromised tunnel stack down on Helm, Argo CD or `kubectl apply`**

After an Owner archives a compromised Claude Enterprise MCP tunnel, the engineer removes the stack in four moves: delete the Deployments and ReplicaSets, delete the gateway pods, uninstall the release, and list what remains. Argo CD users disable automated sync beforehand. Only Helm installs include the third move; Argo CD and `kubectl apply` installs skip `helm uninstall`. For the install name `mcp-tunnel`:

```bash
kubectl delete deployment,replicaset -n mcp-tunnel -l app.kubernetes.io/instance=mcp-tunnel --cascade=orphan
kubectl delete pod -n mcp-tunnel --grace-period=1 \
  -l app.kubernetes.io/instance=mcp-tunnel,app.kubernetes.io/component=gateway
helm uninstall mcp-tunnel -n mcp-tunnel
kubectl -n mcp-tunnel get pods
```